Line up someone with the right role before starting the cleanup of a Claude Enterprise MCP tunnel domain or ID fix. Deleting Helm Secrets and printing fingerprints happen at the install, but revoking a token or a certificate authority (CA) happens on a tunnel's page in claude.ai and is done by an Owner or Primary Owner. Those pages are reached through **Organization settings > Tunnels** (https://claude.ai/admin-settings/tunnels).